**Why a saved file cannot replace the reply**

The person reads the reply, and every delimited block and outbound check lives there, so a document that exists only on disk has gone unseen and unchecked. For that reason each document appears complete in the reply, with any saved file being an extra in Word or Excel format and not `.txt`. Two related instructions sit beside this one: ask for the approver's name instead of reading it from the account, and summarise a saved record passed to another skill without pasting raw YAML. Claude receives all of them from `data-consolidate` in Claude for Manufacturing.